**`/memory` and Copy conversation in Claude Code on the web**

Claude Code on the web received two additions in version 2.1.348. The `/memory` command came to some cloud sessions, where it shows the `CLAUDE.md` files that the session loaded. A Copy conversation button came to some cloud and Remote Control sessions. That button is offered when copying a long conversation misses some messages.